**Q: We run one gateway that receives MCP event webhooks for lots of subscriptions, each with its own secret. I figured I'd have to parse the JSON first to work out which secret applies, which feels backwards. Is there a better way?**

There is, and it doesn't involve the body. SEP-3415, the MCP Events Extension (created 2026-10-05, Final), defines an MCP-specific header, `X-MCP-Subscription-Id`, that carries the subscription `id` on webhook deliveries:

```
X-MCP-Subscription-Id: sub_a3f1c8e2b0d49f7e
```

Your gateway reads that header, selects the matching secret, verifies `webhook-signature`, and only then parses the JSON. The value is the `id` that the server returned from `events/subscribe`. Treat it as a routing handle: it MAY be logged, and knowing it authorizes nothing.